**New to Claude here. People keep saying "artifact." What does that mean, and what can one do?**

In the Claude apps, an artifact is something you make by describing it to Claude. A dashboard and a pricing calculator are two examples Anthropic gives. According to Anthropic's December 9, 2026 announcement of the Explore page, where shared artifacts can be found, artifacts have three notable abilities. They can use live data. You can ask Claude questions inside them. You can also install an artifact as an app on a Mac or Windows computer.